Priya publishes a linting plugin for Claude Code almost weekly. The release that suits users on an older Claude Code is tagged, yet it now sits seventh from the top of her tag list, and those users aren't offered it.

When the newest release's `engines` range (the Claude Code versions it supports) excludes a user, Claude Code v2.1.323 or later looks for an earlier compatible release. It tries up to five tags, highest first, so Priya has to keep a compatible release among her five highest tags.

The lookup skips pre-release versions, and it skips tags at or above the version of the out-of-range release. For that reason, she increments `version` in `plugin.json` whenever she changes the range. These rules hold for `github`, `url`, `git-subdir`, and relative-path sources.